**Progress updates in long tool chains**

Progress updates, in beta on Claude Platform, are the brief notes that Claude writes to introduce a tool call. Their frequency is not constant. In long chains of tool calls Claude writes fewer of them, so an agent that works through many calls can go quiet. The behavior applies to the supported models, which are Claude Fable 5.2, Fable 5.1, Fable 5, Mythos 5.2, Mythos 5.1, Opus 5.6, Opus 5.5, Sonnet 5.6 and Sonnet 5.5. Higher effort is the other condition that reduces the number of updates.